**Does "self-hosted" mean I have to write and run the agent loop myself?**

A coworker told me that choosing `self_hosted` in Claude Managed Agents means the whole agent moves onto our machines, which sounds like a lot to own.

**Answer:** Your coworker is overstating it. In an environment with `config: {type: "self_hosted"}`, the agent loop remains with Anthropic. Only tool execution moves to you: `bash` commands, file operations and code run in a container that you control. The link between the two sides is an outbound-polling worker, which polls outward from your infrastructure. You also take over control of egress, because the environment's `networking` block does not apply, and you should expect resource mounts and memory stores to behave differently than in a cloud environment.